**Naming the workspace in the AWS request**

While reviewing a teammate's pull request, Oleg sees a command that fetches a flagged message through AWS. It has the signed credentials and the version line, yet nothing in it says which workspace the call is for.

On Claude Platform on AWS, the curl call to Get Review Item, the beta Compliance API endpoint that returns a message Anthropic flagged for an organization to review, names the workspace with the `anthropic-workspace-id` header. That header comes in addition to the SigV4 credentials and `anthropic-version`. Oleg suggests adding the last line here:

```bash
curl https://aws-external-anthropic.$AWS_REGION.api.aws/v1/compliance/review/items/$ITEM_ID \
    -H 'anthropic-version: 2026-10-21' \
    --aws-sigv4 "aws:amz:$AWS_REGION:aws-external-anthropic" \
    --user "$AWS_ACCESS_KEY_ID:$AWS_SECRET_ACCESS_KEY" \
    -H "x-amz-security-token: $AWS_SESSION_TOKEN" \
    -H "anthropic-workspace-id: $ANTHROPIC_AWS_WORKSPACE_ID"
```

The variable `ANTHROPIC_AWS_WORKSPACE_ID` holds the team's workspace ID.